A backend developer is building an agent that will update records in several internal systems, and her team lead wants the company's rules checked each time it reaches out to do something. According to the Anthropic and Google Cloud webinar "Claude on Google Cloud: Monitoring and Securing Agents at Scale", the Claude Agent SDK provides two mechanisms for this: its hooks and its permission layers. Together they let developers enforce policy on every tool call, the point at which an agent invokes a tool to take an action. This speaks to the webinar's question of how to enforce what an agent is allowed to do, which matters because autonomous agents can make decisions without manual human review. The on-demand technical session lists these hooks and permission layers among the topics attendees learn.